Not every attempt to delete a Claude account can be finished with a button click. A user may open Settings > Account and find no "Delete account" button there. In that case, deletion requires asking the Support team for assistance, and the sign of this situation is the label "Contact support" shown where the delete button would be.